Finding exactly what the workshop exercise asks a participant to write takes a diff of one directory, because nothing else changes between the stubbed app and the finished one: UI, lib and config match. Run from the finished app's folder, the command is:

```bash
diff -ru ../starter/app/api app/api
```

It contrasts the `app/api` route handlers of `starter/` with those of `solution/` in Deal Desk, the Claude Managed Agents sample in Anthropic's anthropics/cwc-workshops repository.